**Deleting, listing and filtering Admin API keys from C#**

Code that deletes an Admin API key through the Anthropic C# SDK lost its endpoint on 2026-12-21, when version 13.24.0 removed it. The delete operation had been added a week earlier, on 2026-12-14, alongside read, update and list operations for Admin API keys. Narrowing the API key list by type or principal dates from that same earlier release, as does the `key_type` field. The release that brought all of these was 13.21.0.